The Claude Console displays memory updates from Claude Managed Agents as session events. Using these events, developers can trace what an agent learned and where that knowledge came from. Anthropic describes this visibility in the Console as an addition to the detailed audit log that tracks all changes to memory.